Sofia wants to check her new browser driver in a unit test. Her workaround so far has been to send real prompts to a model and hope it calls the action she needs.

A driver for the browser toolset (`browser_toolset_20260801`, a beta helper in the Anthropic TypeScript SDK) can be exercised with no API request at all. She builds a `BetaToolUseBlock` by hand, the same kind of block that normally carries a model's call, and passes it to the toolset's `toolResult()` method:

```ts
await browser.toolResult({
  type: 'tool_use',
  id: 'toolu_1',
  toolset_name: 'browser',
  name: 'navigate',
  input: { url: 'example.com' },
});
```

Here `browser` is an instance of her `BetaAbstractBrowserToolset20260801` subclass. `toolResult()` also runs her policies and her `confirm` callback, so the test covers refusals as well as the driver. A refusal or failure comes back as an `is_error` result.